A plugin's Model Context Protocol (MCP) server or connector in Claude Cowork can be blocked from a host even though such servers usually sit outside the virtual machine (VM). This can happen in setups where Claude launches them in the VM or contacts them from inside it, which puts their traffic under the network settings that block hosts not allowed. One such setup is an organization enabling the `requireCoworkFullVmSandbox` managed setting, which has no effect where Claude Desktop is deployed with the organization's own model provider.